**Parent and child spans for Claude calls**

*Newbie question about OpenTelemetry. My Java request handler has its own span. What makes the Claude API's span show up under it instead of standing apart?*

Placement of the call does it. Make the Anthropic Java SDK call from inside one of your own spans, meaning while that span is the current one. The result is three nested levels:

1. Your application span, on the outside.
2. The SDK span, contained in yours.
3. The API span, contained in the SDK span.

For your handler, that means starting its span, making it current with `span.makeCurrent()`, calling the SDK within that scope, and ending the span afterward. This nesting is how Claude API spans get connected to an application's own traces.